Three places in a Claude API request can hold prompt cache control when the request is built in Java: a text block, a tool definition and the request's top level. The matching builders in the Claude Java SDK are `TextBlockParam.builder()`, `Tool.builder()` and `MessageCreateParams.Builder`. One method name covers all three, `.cacheControl(...)`, and its argument is always a `CacheControlEphemeral`.

```java
CacheControlEphemeral cache = CacheControlEphemeral.builder().build();

TextBlockParam.builder().cacheControl(cache);       // text block
Tool.builder().cacheControl(cache);                 // tool definition
MessageCreateParams.builder().cacheControl(cache);  // top level
```